**How to add tool listing and tool calling to a Python MCP client**

This procedure follows the project in the Claude Academy course "Claude with Amazon Bedrock", where a custom client class in `mcp_client.py` wraps a client session from the MCP (Model Context Protocol) Python SDK. The session is the connection to the MCP server. The project's CLI code needs the client at two moments: when it gathers the available tools to send to Claude, and when Claude asks for a tool to be executed. Each moment gets one method.

**Step 1: List the tools.** Call `list_tools()` on the session and return the `tools` attribute of the result.

```python
async def list_tools(self) -> list[types.Tool]:
    result = await self.session().list_tools()
    return result.tools
```

**Step 2: Execute a tool.** Hand the tool's name and a dictionary of input parameters to the session's `call_tool()`.

```python
async def call_tool(
    self, tool_name: str, tool_input: dict
) -> types.CallToolResult | None:
    return await self.session().call_tool(tool_name, tool_input)
```

Both methods stay short because the session handles the communication details.

**Step 3: Check the result.** The client file has a simple test harness at the bottom, which runs when the file is executed directly.

```bash
uv run mcp_client.py
```

The harness connects to the MCP server and prints the available tools. The output should show each tool definition, including its name, description and input schema.